# Troubleshooting a Claude Code plugin during development

A Claude Code plugin is a directory of skills, agents, hooks, and MCP servers, named by a manifest at `.claude-plugin/plugin.json`. These four problems come up while building one.

**Nothing loads, and there is no error.** Check the path you gave `--plugin-dir`, the flag that loads a plugin for one session without installing it. It expects the plugin root: the folder that holds `.claude-plugin/plugin.json` and component directories such as `skills/`. Given a marketplace root, Claude Code doesn't read `marketplace.json`, so the plugins under `plugins/` stay unloaded and no error is shown. Pass the folder of a single plugin, or add the marketplace.

**The plugin appears, but its skills don't.** Either `skills/` sits inside `.claude-plugin/`, or a `skills` entry in the manifest names a file. Move `skills/` up to the plugin root, make every `skills` entry point at a directory that contains `SKILL.md`, and then run `/reload-plugins` in the session.

**The `userConfig` dialog never opens.** The dialog for a plugin's `userConfig` options doesn't open when you load the plugin with `--plugin-dir`, and it doesn't open when you run `claude plugin install` in the shell. With the plugin loaded, open it from inside the session:

```text
/plugin configure <plugin-name>
```

**Everything loads, but Claude doesn't act as intended.** A clean load doesn't show that the plugin steers Claude the way you want. Run `claude plugin eval` in your shell. It runs your test cases both with the plugin and without it, then scores the difference.